Imagine a colleague edits an IAM role between the day your Amazon S3 bucket passed its test and the day you attach it to a workspace. Enterprise Frontier Safeguards (beta) can then reject the save. Edits to the KMS key, bucket settings, or an AWS organization policy can do the same, as can another Anthropic organization's use of part of the setup (or of the AWS account, with fixed role names). Repair the cause and save again, or ask your Anthropic account team if you can't find it. A lone "Another organization's External Storage" failure is handled differently. All of these are repeated **Test setup** checks.